A hobbyist runs a Ruby chat bot for a board-game club on a laptop. He signed in from the terminal instead of creating a key, and the bot answered questions happily at first. Later, with no code changes, every call to Claude began failing with an authentication error.

The cause is an expired token. Signing in with `ant auth login` stores an access token, and the Anthropic Ruby SDK doesn't renew that token. Once it expires, requests to the Claude API fail with an authentication error, which explains why a working bot stops on its own. Renewal happens outside the SDK, with the `ant` command line:

```bash
ant auth print-credentials --access-token > /dev/null
```

That command renews and saves the token if it has expired or expires within 2 minutes. The bot's Ruby code needs no edit.